**Q: How long could Cognition's coding agents stay on task before Claude Fable 5?**

Not long, according to Silas Alberti, SVP of Research at Cognition, the company that makes the AI software engineer Devin. "Before Fable, you could delegate agents that could stay on-task for a couple of minutes, maybe an hour," he said. Past that point, sessions drifted. Juggling options was another weakness in Cognition's experience: a model earlier than Claude Fable 5, given five ideas to weigh at once, would lose track and get confused. How long an agent could run before losing the thread was the ceiling that remained despite earlier progress.